**Schema mapping: a database table for Claude Academy enrollments**

Claude Academy, Anthropic's course site at academy.claude.com, keeps one enrollment per member per course. Claude Enterprise organizations can list these through the Admin API unless HIPAA readiness is enabled. Records arrive in the response's `data` array, next to a `next_page` field, each with `type` set to `academy_enrollment`. When `data` is empty, no enrollments count toward the organization.

| Column | API field | Example value |
|---|---|---|
| Primary key | `id` | `acen_01HXYZABCDEFGH` |
| Member | `actor.user_id` | `user_01J3K4L5M6N7P8` |
| Email | `actor.email_address` | `sam@example.com` |
| Course | `course_id` | `acco_tk9do23ky8ac` |
| Title | `course_title` | `Claude Code 101` |
| State | `status.type` | `completed` |
| Finished | `status.completed_at` | `2026-10-08T18:04:00Z` |
| Created | `created_at` | `2026-10-03T16:20:00Z` |
| Changed | `updated_at` | `2026-10-08T18:04:10.250000Z` |
| Badge | `badge_issued_at` | `2026-10-08T18:04:10Z` |

**Why `id` is the primary key.** It survives changes to the enrollment, so a record read again overwrites its earlier row. That also absorbs unchanged enrollments that the `updated_at_gte` filter may send a second time. C# and Go call it `ID`, and Java exposes `id()`.

**When to fill Member and Email.** Fill them only after confirming that `actor.type` is `user_actor`, since Anthropic can add actor types.

**Why State and Badge are separate columns.** They answer different questions. State equal to `completed` means that the member finished. Badge says whether and when the course's badge was issued, and it can't stand in for completion, because some courses have none and a badge can be deleted or revoked. Outside Python, look for `BadgeIssuedAt` in C# and Go, `badgeIssuedAt()` in Java and `badgeIssuedAt` in PHP.